**New to IT support here! Word froze on one person's PC while she was using Claude for M365, and a colleague said Windows saves something in her profile about it. What did he mean?**

He meant Windows Error Reporting, or WER, which keeps a report for each crash or hang. Per-user reports are usually saved under `%localAppData%\Microsoft\Windows\WER`. For the signed-in user, open this folder:

```text
%LOCALAPPDATA%\Microsoft\Windows\WER\ReportArchive
```

Note the word "usually". This per-user location comes from an archived Microsoft Learn blog post, "Windows Error Reporting (WER) for developers". If nothing there matches the time Word froze, try the machine-wide folder, `C:\ProgramData\Microsoft\Windows\WER\ReportArchive`, because a report can be in either place.